The exit multiple method is the alternative way to find terminal value in Task 3 (Valuation Analysis) of the initiating-coverage skill, from Anthropic's anthropics/financial-services repository:

```
Terminal Value = EBITDA(2029) × Exit Multiple
```

EBITDA(2029) is the final projected year's EBITDA, and the exit multiple is the current peer trading median, for example 12-15x EBITDA. The skill says to choose either this method or its preferred perpetuity growth method, or to average the two.